Webhook events from Zoom can arrive late or not arrive in full, leaving a system's stored view of its meetings (the projection) out of date. The Zoom plugin in Anthropic's knowledge-work-plugins repository handles delayed or incomplete delivery by reconciling state from the Zoom REST API. When meeting lifecycle events are missing, the job of repairing the projection falls to a scheduled reconciliation poller, one of the fallbacks in the plugin's High-Volume Meeting Platform pattern.